Besides formula errors, the comps-analysis skill in the market-researcher plugin of Anthropic's financial-services repository lists documentation and scope mistakes for comparable company analyses. On documentation, it flags hard-coded inputs that lack a cell comment citing their origin or explaining the assumption, missing hyperlinks to SEC filings or data sources when those are available, and outdated data used without disclosure. On scope, it flags including too many metrics without clear purpose and including non-comparable companies, meaning ones with different business models.